**Surviving a crash between running a tool and reporting it**

If a client dies after its tool finishes but before the answer goes out, a restarted process needs to know what happened. Saving the event ID ahead of the run and the result ahead of the send, somewhere that persists beyond the process, gives it that knowledge. Claude Managed Agents clients need this for sessions with async tools, where idle events can list a call again. The safeguard may be skipped only for tools that are harmless to repeat, and it is missing from the otherwise compatible Python and TypeScript sample "Reference: Custom Tool Loop".